Teams that rely on service account impersonation or on Google's Workload Identity Federation can keep doing so with Claude Models on Google Cloud (Anthropic managed). Both work through the mechanism that also covers three other cases: a developer who has run `gcloud auth application-default login`, a service on Google Cloud with an attached service account, and a process pointed at a key file by `GOOGLE_APPLICATION_CREDENTIALS`. That mechanism, from which the platform's SDK clients (in beta) get a Google access token, is Application Default Credentials.